A bid writer at a construction firm has a tender due at five o'clock. At two, Claude tells her that she has reached her limit for the current session, and waiting for the allowance to return on its own would cost her most of the afternoon.

As a member of a Claude Team plan, she should check whether she has a limit reset. A limit reset puts a usage limit back to full, and she can use it on her five-hour session limit or on her weekly usage limits. Here the five-hour session limit is the one blocking her, so a reset would let her return to the tender.

This option exists only if she has a limit reset. Without one, usage credits enabled by her organization also let members work past their included limits.